**Q: I only care about two of our projects, and only one person's activity in them. Do I have to download everything and trim it myself?**

No, use `filter[]` on the Claude API's Get Chat Project Usage endpoint (`GET /v1/organizations/analytics/apps/chat/projects`, Claude Enterprise, `read:analytics` scope). Each entry has the form `dimension:value`, for instance `filter[]=rbac_group_id:{id}`. Three dimensions work here: `project_id`, `rbac_group_id` and `user_id`. Any other dimension gets a 400.

Entries that share a dimension are combined with OR, and different dimensions are combined with AND. For your case, fill in the tagged IDs:

```
filter[]=project_id:claude_proj_...&filter[]=project_id:claude_proj_...&filter[]=user_id:user_...
```

That reads as either project, and that user. One request can hold up to 100 entries.